**Moving between strings, arrays and structs in BigQuery**

Splitting a string in BigQuery produces an ARRAY: that is the return type of `SPLIT(str, delimiter)`. Going the other way, `ARRAY_TO_STRING(array, delimiter)` joins the elements into one string. Arrays are otherwise handled with `ARRAY_AGG(column)`, `UNNEST(array_column)`, `ARRAY_LENGTH(array_column)` and the membership test `value IN UNNEST(array_column)`. A field inside a struct is read as `struct_column.field_name`. The skill that lists this BigQuery syntax is sql-queries, part of the Data Analyst plugin in Anthropic's knowledge-work-plugins repository.